Amazon Bedrock is how LaunchNotes accesses Claude, and CEO Tyler Davis explained its main value in Anthropic's LaunchNotes case study: "What we value most about Bedrock is the straightforward access to the Anthropic foundational models while keeping our customers' data within our control." Davis said this lets LaunchNotes focus on building a great user experience while ensuring that its data privacy and security are sound.